Mateo's fintech team has a proxy for model traffic, but it speaks Google Cloud's protocol. He needs to know how an automated vulnerability scan can use it.

The Claude Security plugin's GitHub Action handles a model gateway with another protocol through extra inputs beside `model_base_url`:

- Amazon Bedrock: `use_bedrock: "true"` and `aws_region`.
- Google Cloud: `use_vertex: "true"`, `vertex_project_id` and `vertex_region`, with the URL ending in `/v1`.
- Microsoft Foundry: `use_foundry: "true"`.

Mateo takes the Google Cloud set, ends his gateway URL in `/v1`, and picks a region value such as `global`. He must also set `model_auth_token`, the gateway's key, because a gateway for Google Cloud needs it. With another provider the key can be left out, but then the provider's own credential goes to the gateway.